In the Claude marketplace, the developer tier Verified marks plugins whose developers have had their identity verified by Anthropic. One plugin holding that tier appears in the Claude settings category and changes the look of Claude Code in the Claude desktop app. Its maker is MakeBox AI, and its name is Modify Your Claude Code Desktop by MakeBox.